**Does context editing on the Claude API rewrite or paraphrase my agent's earlier turns? I don't want a summary standing in for the history.**

No summary is written. Context editing works by removal: it clears tool results and thinking blocks from the transcript, and configurable thresholds determine when that clearing happens. It suits an agent whose context goes stale over many turns, such as one carrying search output it has already acted on or reasoning it has already finished. Summarizing is what a different feature, compaction, does. One limit to plan around is that context editing operates only within a session. Anything the agent must retain for a later session belongs in memory, meaning files that Claude reads and writes in a memory directory.